**Q: I added a line to my Claude Code plugin command that runs a shell script, and it fails. I suspect it's because the command has no frontmatter granting permission. Is that plausible?**

Yes, that matches a mistake listed in the examples of the command-development skill, in the plugin-dev plugin of anthropics/claude-plugins-official. Under "Forgetting to allow required tools", they show a bash execution that will fail without Bash permission:

```markdown
# Missing allowed-tools
!`bash script.sh`  # Will fail without Bash permission
```

The fix is to declare the tool in the YAML frontmatter at the top of the command file, using the `allowed-tools` field:

```markdown
---
allowed-tools: Bash(*)
---
!`bash ${CLAUDE_PLUGIN_ROOT}/scripts/script.sh`
```

The corrected version also locates the script through `${CLAUDE_PLUGIN_ROOT}`, the environment variable for the plugin's root.